**`/loop` confirmations in cloud sessions**

The confirmation for `/loop` in Claude Code's cloud sessions gained a note in version 2.1.319. The note says that a timer stops with its container. Along with that note, the confirmation makes an offer of a loop that survives. The addition is specific to cloud sessions.